A construction-scheduling product has an agent that regularly needs rarely used integrations, such as a weather lookup or a supplier catalog. Its architect reads that Anthropic saved 45% at 502 tools by marking extra tools `defer_loading` behind tool search, and takes that as proof the model will find hidden tools when needed.

The measurement does not show that. In Anthropic's 20-issue triage runs on Claude Sonnet 5, with prompt caching on, the agent's own two tools were always loaded and received every tool call. No run called a tool from the catalog, and none called the tool search tool. The result therefore establishes only what it costs to carry definitions that go unused.

Before deferring the scheduling integrations, the architect should build test tasks that require a deferred tool, then confirm that the agent searches for it and calls it, and record the cost of those runs.